The lead-triage skill in Anthropic's Small Business plugin tells Claude to check for flat scores before it shows a ranked list of HubSpot leads. The test compares the top and bottom composite scores, each lead's 0–100 total. If they differ by less than 10 points, the scoring model has not separated anything. Claude is then to say so plainly and explain that the CRM has no logged emails, calls or site visits for those leads.